Session running time and independent rounding are the two reasons a test like "thread costs must add up to the session cost" fails in Claude Managed Agents. Running time is counted in the session's total on top of what the threads report. Rounding happens figure by figure, so the rounded parts need not match the rounded whole. A check that needs the real total should skip the addition and read `list_cost` from the session object's `usage` or from a `session.usage` event.